`admin_api_key_actor` is the `actor.type` that identifies an Admin API key's calls to the Admin API in the Claude Compliance API's Activity Feed. Those calls appear under activity types other than `compliance_api_accessed`, so query without that filter. Keep the activities whose `actor.type` is `admin_api_key_actor` and whose `actor.admin_api_key_id` matches the key. The `admin_api_key_id` value has a different prefix from the same key's `api_key_id`.